**Design note: a recurring metrics report built on Claude in Chrome**

*Goal.* A product team wants weekly numbers from Amplitude and Mixpanel ready before its weekly product sync, without someone scrambling to pull them ahead of the meeting.

*Approach.* The team uses Claude in Chrome, a browser extension available to all paid plan users. Claude navigates the analytics dashboards, extracts the metrics it is told to find, and compiles a summary suitable for pasting into a team update or Slack. Exports, tab-switching and manual copying drop out of the routine.

*Access model.* Claude relies on browser use, meaning that it works through the browser sessions of the person running it. It can open the same dashboards and reports as that logged-in user. The design therefore includes no API keys and no integrations to configure; the owner of the workflow logs into both tools in Chrome before starting.

*Reuse.* When a prompt produces a pull that covers everything needed, its owner saves it as a shortcut, a stored workflow, by clicking the shortcut icon below that successful prompt.

*Triggers.* The workflow can start in two ways:

- **On a schedule.** The clock icon in the extension panel schedules a workflow, and a saved shortcut can be given a time for its next run. The team chooses Monday morning, so the summary is waiting before the sync.
- **On demand.** When someone wants the numbers at another moment, typing "/" and selecting the shortcut triggers the workflow manually.